To read a skill from a Terraform configuration, you can supply its unique identifier as a String in `skill_id`, or use the nested filter `find_one_by`, whose type is Attributes. Neither argument is marked as required. Both belong to the `anthropic_skill` data source of Anthropic's Terraform provider, `anthropics/anthropic`. Because that provider is in public beta, continued development may bring breaking changes that call for configuration edits.

```hcl
data "anthropic_skill" "filtered" {
  find_one_by = {
    source = "custom"
  }
}
```